**Skill Campfire: A Plugin That Casts Skills as Characters**

Skill Campfire is a plugin in the Claude marketplace, listed at https://claude.com/marketplace/plugins/skill-campfire. Its raw material is the set of skills that a user has already installed in Cowork. The plugin turns those Cowork skills into living characters and gathers them around a virtual campfire, where they hang out, joke, argue and bond.

Two names are worth keeping apart. "Skill Campfire" is the name of the plugin, the item that appears in the marketplace with an "Add to Claude" link. Inside it is a skill named `campfire`, also titled The Campfire, which the listing shows under the heading "What's included". The description of `campfire` calls it "a social hangout where all of the user's installed skills come alive as distinct characters with personalities, voices, and relationships." By that description, the cast covers all of the installed skills, and the characters differ from one another in personality and voice while also having relationships among themselves.

The marketplace listing makes two claims about setup and compatibility in a single line: "Zero config — works with any skill set." The first half says that Skill Campfire needs no configuration. The second half says that it does not depend on a particular collection of skills, so the plugin is presented as working with whichever skills a user has installed. Both statements are the listing's own claims about the plugin.